# A Local Development Session With a Zoom App, in Sequence

This sequence applies checks from the Zoom Apps SDK 5-Minute Preflight Runbook, the `RUNBOOK.md` file in the `zoom-apps-sdk` skill of the partner-built Zoom plugin in anthropics/knowledge-work-plugins. The runbook is intended for use ahead of deep debugging, to catch common integration failures fast. It is recommended as an operational convention, not required as a skill file; `SKILL.md` remains the agent-skill standard entrypoint.

**Starting the tunnel.** Local work calls for a stable HTTPS tunnel, such as ngrok or an equivalent. Whenever the tunnel URL changes, the Zoom Marketplace config needs to be updated.

**Testing the endpoints.** Three commands should each return HTTP 200/3xx with valid HTML or JSON, and not a generic 404/502 page:

```bash
curl -sS -i "$ZOOM_APP_URL"
curl -sS -i "$ZOOM_APP_CALLBACK_URL"
curl -sS -i "$ZOOM_APP_BASE_URL/api/config"
```

In order, they verify that the app URL is reachable and returns HTML, that the OAuth callback URL is reachable, and that the backend token/config endpoint returns JSON.

**If the panel comes up blank.** The 60-second triage confirms that the app URL uses HTTPS and opens directly in a browser, that Marketplace allowlists the exact host down to subdomain differences, that the network tab shows no repeated 30x responses from a redirect loop, that CSP and X-Frame-Options leave Zoom's embedded browser unblocked, and that the configured tunnel URL matches the active tunnel.

**Checking In-Client OAuth.** Redirect and callback handling must suit the Zoom Apps flow, and state/PKCE handling should be validated where it has been implemented.

**After changing scopes.** The developer confirms the scopes and re-authorizes the app.